**Q: Claude Code vuln report: what's the link?**

Use Anthropic's HackerOne submission form. The address is:

https://hackerone.com/4f1f16ba-10d3-4d09-9ecc-c721aad90f24/embedded_submissions/new

The link points to hackerone.com and not to an anthropic.com address because HackerOne is where Anthropic manages its security program. This form is the one Anthropic provides for reporting vulnerabilities, including vulnerabilities that you find in Claude Code. Copy the URL in full, including the long identifier in the middle (4f1f16ba-10d3-4d09-9ecc-c721aad90f24) and the /embedded_submissions/new ending. For general trust and safety information, as opposed to filing a report, visit the Anthropic Trust Center at https://trust.anthropic.com or the Transparency Hub at https://www.anthropic.com/transparency.